Duplicate actions in a Zoom Meeting SDK Web Component View app are avoided by making callback, promise and event handlers idempotent, so that running one twice does nothing extra. Such an app should also deal explicitly with reconnects and waiting-room transitions, and tie each change in meeting or session state to the identity and role of the participant. These three practices make up the event/state handling check in the preflight runbook of the Zoom plugin for Claude, in Anthropic's knowledge-work-plugins repository.